**Q: I've written plenty of MCP servers. What's the actual difference in the constructor that makes one a Claude Code channel?**

One required key. In the TypeScript MCP SDK's `Server` constructor, set `capabilities.experimental['claude/channel']` to an empty object:

```ts
capabilities: { experimental: { 'claude/channel': {} } }
```

The value is always `{}`. Its presence is what counts, because it makes Claude Code register the notification listener for the events your server pushes into the session.

Only two constructor fields are specific to channels, which are in research preview: that one and the optional `capabilities.experimental['claude/channel/permission']`, which lets a channel receive tool approval prompts. The other two fields a channel uses, `instructions` and `capabilities.tools`, are standard MCP and should already be familiar to you.